To finish faster, three teammates split up the cost work on their insurance-claim intake assistant, which runs on Claude and has a scored test set. One compares models, one cleans up the prompt, and one promises to look at caching on Friday.

That plan breaks the structure of an eval-driven cost-reduction search, where the levers are worked in a fixed order. Each position exists because running that step later corrupts or wastes the steps in between. Caching health is Step 0, since it determines whether cost measurements are accurate, so Friday is too late: the model comparisons from earlier in the week could rest on bad numbers. Step 1 audits the existing prompt and request configuration. Step 2 walks the combinations of model and effort. The team should do these in sequence and repeat the caching check after every model or effort decision.